On Claude Platform, a safety classifier is a check applied to what an app sends and to what the model returns. If a classifier declines a request, the Claude API produces a refusal. A refusal has the shape of a normal response, but it holds no answer or only a portion of one. The app is responsible for detecting it. Once detected, the request can usually be answered by falling back, which means sending it to another model.